**Is "Dismiss session" a snooze button?**

*I'm fairly sure a risk detection flag on our self-hosted Claude Managed Agents agent is wrong, but not certain. I thought I'd dismiss it for now and revisit next week.*

Don't use it that way, because a dismissal is final and can't be undone. It exists for flags raised by mistake. Settle your doubt first: expand the finding, read the evidence under **From the transcript**, and, if needed, open an excerpt and click **Open session** to read the whole session. Once you've concluded that the flag is wrong, open the ⋯ menu on the session's row and click **Dismiss session**.